`search_meetings` is a read-only tool on the main Zoom MCP server for semantic meeting discovery. The Zoom plugin's tool reference lists its verified scope as `meeting:read:search`. Every parameter is optional:

- `q` (string): search query keyword
- `from` (string): UTC start datetime
- `to` (string): UTC end datetime
- `page_size` (integer): results per page, default `50`, max `300`
- `next_page_token` (string): pagination token, which expires in 15 minutes